GKE Workload Identity, paired with a binding from a Kubernetes service account to a Google service account, makes a Google Kubernetes Engine (GKE) pod look the same to Anthropic as a Cloud Run service or a Compute Engine instance. The GKE metadata server answers at the same fetch URL, the token it returns names `https://accounts.google.com` as issuer, and the `email` claim is the same. Claude API Workload Identity Federation is therefore configured on the Anthropic side exactly as for those other Google Cloud platforms, with no GKE-specific step.